On Monday morning Dmitri upgraded his CRM company's connector so it could give Claude step-by-step sales playbooks. By lunchtime none of them had appeared, and he was about to roll back the deployment.

The playbooks are skills served through the MCP Skills extension, which requires the server to serve MCP revision 2026-07-28. After a connector starts to serve that revision, its skills can take a day to show. A few hours of silence doesn't prove that the deployment is broken.

A shorter delay applies later: when the skill list changes, the changed list can take hours to show in Claude chats. While he waits, Dmitri can inspect the server in Claude Code. He adds it with `claude mcp add`, enters `/mcp`, selects the server, and looks for **Protocol** 2026-07-28 and **View skills**. Skills from a server added this way require Claude Code v2.1.331 or later.